Storing data outside the US is one condition under which an organization can't create a new allow or block rule for Claude's network requests in Claude Tag, or edit an existing one. These rules are a Bundle's domain entries, handled through the Claude Tag API, a beta for Claude Enterprise organizations only. An organization in that position belongs to the category known as organizations with restricted changes, which can neither add nor update entries.